**Q: I've got an admin-level AWS profile on my dev server already. Any reason not to point Claude Desktop's SSH sessions at it? It's only for model calls, surely.**

The profile is used for more than model calls. In a Claude Desktop SSH remote session on Amazon Bedrock that signs in with the host's profile, any `aws` commands that Claude runs on the host use that same profile. Whatever the profile is allowed to do, those commands run with it.

Give the host's profile access to Amazon Bedrock only, and then protect the AWS files on the host. This applies to Linux and macOS hosts with Claude Desktop 7.37095.0 or later, the requirements for signing in with the host's profile.